**My chat app makes a separate Claude call for every turn. How can I tell in my OpenTelemetry data which calls belong to the same chat?**

Give them a shared conversation ID. The Anthropic SDK has an OpenTelemetry option, `conversation_id` in Python, that links several calls into one conversation. The SDK writes the value you supply to `gen_ai.conversation.id`. Nothing is set by default, so you provide the ID in code, for example `"conv_42"`. The option is `conversationId` in TypeScript, Java and PHP, `ConversationId` in C#, `option.WithOpenTelemetryConversationID()` in Go, and `.conversation_id()` in Rust. Keep personal data and secrets out of the value, because it is exported in both content modes, `metadata_only` and `content`.